**Which endpoint do the ZDR and HIPAA entries for Claude data residency actually refer to?**

They refer to `/v1/messages`, the Claude Messages API endpoint, when the call includes `inference_geo`. That parameter chooses where model inference runs and takes `"us"` or `"global"`. It is a single field in the `POST /v1/messages` body:

```json
"inference_geo": "us"
```

For that endpoint and parameter, data residency has two statuses. Zero data retention (ZDR) is eligible, though restrictions apply to Covered Models. HIPAA is eligible. No other endpoint is named as applicable for the data residency feature, and the call has to use a model that supports `inference_geo`, since data residency is limited to select models.